# `a thread ID in this reply belongs to another repository's pull request`

This Claude Code message concerns the ID of a pull request review thread. It says that a reply carries a thread ID belonging to a pull request in a different repository. To recover, ask Claude to look up the review thread's ID again. The error and its fix apply in the Claude Code CLI, the Desktop app and cloud sessions, which all wrap the same CLI.